Catalyst by Zoho is a plugin listed in the Claude marketplace, where its page offers an "Add to Claude" action for adding it to Claude. The listing carries the tagline "Build, deploy and host apps." The plugin shares its name with Catalyst by Zoho, which the listing describes as a full-stack development platform.